For traditional machine learning work, the Domino Data Lab plugin for Claude can set up experiment tracking with MLflow. The setup configures experiment names that are unique, and it configures auto-logging as well. On the plugin's Claude marketplace listing, the command that performs this MLflow setup is the following one:

```
/domino-experiment-setup
```